**My parser expects advice in every `advisor_tool_result`. Safe?**

*I read `content` from each `advisor_tool_result` block and log it as the advisor's guidance. We just capped consultations with `max_uses`. Does anything change?*

Yes, your parser needs another branch. With the Claude API's beta advisor tool, where an executor model consults a stronger advisor model, the `content` of an `advisor_tool_result` block is a union of several shapes. One member is an error object. `max_uses` caps advisor consultations per request, and once a request exceeds that cap, the block's `content` is this:

```json
{"type": "advisor_tool_result_error", "error_code": "max_uses_exceeded"}
```

Check whether the `type` inside `content` is `advisor_tool_result_error` before treating it as guidance, then read `error_code`. The cap is counted for each request, so the value does not set a total for the whole conversation.